Listing every FTC guideline, NAD practice note and sector rule buries the few standards a review depends on. To prevent that, a standard must attach to a particular quoted claim or be dropped. The Endorsement Guides at 16 CFR Part 255 therefore need an endorsement, testimonial or influencer content in the copy; disclosure-overlay rules need a triggering claim; and a sector regulator needs copy that targets or implicates its sector. This citation rule belongs to `marketing-claims-review`, a skill in the product-legal plugin of Anthropic's claude-for-legal repository.